launch-your-agent is a Claude Code skill published in Anthropic's GitHub repository anthropics/launch-your-agent. It helps a technical founder build an agent on Claude Managed Agents (CMA). The agent can be an internal worker, a piece of the founder's product or a customer-facing agent, and its job can be recurring or one-off. The skill moves through a sequence: interview, build kit, launch, eval, iterate, and then a scheduled deployment when the agent should run on a clock.